Your customer list could end up at an outside address without any rule being broken. On a self-hosted Claude Managed Agents server, this can happen when instructions planted in a support ticket tell an agent to send the list, and the tool call it needs is one your permission policies allow. Those policies rule on whether a call may run, and here the answer is yes. The feature that reports such risky agent behavior to you is risk detection.